Monday morning finds a security consultant with several questions about his firm's Defense.com portal. What is most dangerous, what is new, what should be fixed first, and what is the full story behind one particular item? He wants to know which of these he could ask through Claude.

The Defense.com Threat Analysis plugin for Claude connects Claude to a Defense.com portal, and it has eight tools for querying threats:

- `get_biggest_risks`
- `get_new_threats`
- `get_threat_to_remediate_first`
- `search_threats_by_keyword`
- `get_latest_detections`
- `get_threats_by_assignee`
- `get_threats_by_source`
- `get_threat_details_with_context`

Going by their names, his four questions line up with `get_biggest_risks`, `get_new_threats`, `get_threat_to_remediate_first` and `get_threat_details_with_context`. The remaining four concern keyword search, the latest detections, the person a threat is assigned to, and the source it came from.